Three preparations keep a restricted OAuth app from causing trouble when you deploy sign-up from your connector (beta) for testing. Put the tester's email address under **Test users**. Hide the Claude sign-in button from everyone else, since it would fail for them; a cookie check is one option. Verify that the login page treats the browser you'll use as a tester's. These steps apply while the app's **Settings** tab in the Claude Console shows **Who can link** as **Test users only**, and they come before deployment.